**Environment variables don't fill in the Anthropic Terraform provider's pins**

Exporting `ANTHROPIC_ORGANIZATION_ID` or `ANTHROPIC_WORKSPACE_ID` doesn't pin the Anthropic Terraform provider to an organization or a workspace. Those two are federation environment variables, and they are part of the credential. The same holds for the like-named settings in a profile file, where the workspace setting says which workspace to sign in to. To pin the provider itself, write the `organization_id` and `workspace_id` arguments inside the `provider "anthropic"` block, since the provider looks for them nowhere else.